A landing page that shows its primary call to action twice, once in the hero area beside an image or video and again at the very end, follows the template in Anthropic's marketing plugin. Its headline names the main benefit in under 10 words and a subheadline elaborates. Between the two calls to action are 3-4 benefit-driven value propositions, social proof such as testimonials, logos, stats and case study snippets, and an FAQ or trust signals to handle objections. The skill that defines this order is `content-creation`.